Last spring Dmitri's team retired a build system and archived its entry among the identity providers that their Anthropic organization trusts. The system is coming back at a new address. Dmitri tries to edit the old entry and receives HTTP 400.

That entry is a federation issuer, a registered external OIDC identity provider, and the Claude API does not allow archived issuers to be updated. The beta Update Federation Issuer endpoint, `POST /v1/organizations/federation_issuers/{federation_issuer_id}`, returns 400 when the ID in the path belongs to an archived issuer. Rewriting the request body will not help, since the refusal comes from the issuer's archived state.

Dmitri's way forward is to create a new issuer for the returning build system. For issuers that are not archived, the update endpoint makes partial changes when called with an OAuth access token that has the `org:admin` scope. Admin API keys are not accepted.